**Q: A colleague told me the Kansas Medicaid manuals can't be pulled with curl and need a real browser. Is that accurate?**

Yes, according to the state Medicaid scrape checklist (`STATES.md`) in the fraud-detection skill of Anthropic's anthropics/healthcare repository, which marks Kansas as browser-only. The KMAP portal holds 50 per-service fee-for-service (FFS) manuals behind a Kendo dropdown, where a ContentID maps to a PDF whose name carries a revision suffix. The checklist also describes the whole site as OAM-gated, so a curl request gets a 302 redirect to `obrar.cgi` instead of the content. The index URL recorded for Kansas is https://portal.kmap-state-ks.us/PublicPage/Public/ProviderManuals, and the row is marked done with a count of 15 PDFs.